**`tunnel-client doctor` before a Helm egress change**

`/tunnel-client doctor` shows how an MCP tunnel's client in Claude Enterprise connects to Anthropic. Run it on every gateway pod before removing the direct route from the Helm chart's egress policy, with the pod's name for `<pod>` and any other install name for `mcp-tunnel`:

```bash
kubectl -n mcp-tunnel exec <pod> -c tunnel-client -- \
  /tunnel-client doctor --config /etc/tunnel-client/config/tunnel-client-config.yaml
```

It passes when both `relay.anthropic.com` hostnames have a `path` line naming the forward proxy and an `auth` line starting with `OK`. The `relay authenticated` log check can't replace it, since a directly connected client passes that check and then drops when the route closes.